# Code review: a `.mobileconfig` payload for Claude Desktop on 3P with Amazon Bedrock

A colleague submitted this managed configuration for a team of developers who already use the AWS CLI:

```xml
<key>inferenceProvider</key>
<string>bedrock</string>
<key>inferenceBedrockBaseUrl</key>
<string>bedrock-proxy.example.corp</string>
<key>inferenceBedrockProfile</key>
<string>claude-desktop</string>
<key>inferenceBedrockBearerToken</key>
<string>YOUR_API_KEY</string>
<key>inferenceBedrockServiceTier</key>
<string>on-demand</string>
```

**No region.** A Bedrock configuration has three basic parts: `inferenceProvider` set to `bedrock`, a region, and exactly one credential source. The provider is right, but `inferenceBedrockRegion` is absent.

**Two credentials.** The payload holds both a named profile and a token. The app would pick the named profile, which precedes the bearer token in its order, but only one source belongs here. Remove `inferenceBedrockBearerToken` (string, since version 1.2581.0). It stores a static token, and profile or helper-script credentials are preferred where the provider supports them.

**Base URL without a scheme.** `inferenceBedrockBaseUrl` (string, since 1.2581.0) is meant for VPC endpoints and gateway proxies. It takes `https://` plus the host and any required path. If this were one of Amazon's Bedrock Mantle hosts, it would also need `/anthropic`.

**Invalid tier.** `inferenceBedrockServiceTier` (enum, since 1.5186.0) accepts only `flex` or `priority`, which the app sends in the `X-Amzn-Bedrock-Service-Tier` header. On-demand is what you get by leaving the key unset.

The revised payload, with a model list added:

```xml
<key>inferenceProvider</key>
<string>bedrock</string>
<key>inferenceBedrockRegion</key>
<string>us-west-2</string>
<key>inferenceBedrockBaseUrl</key>
<string>https://bedrock-proxy.example.corp</string>
<key>inferenceBedrockProfile</key>
<string>claude-desktop</string>
<key>inferenceModels</key>
<string>["us.anthropic.claude-sonnet-5"]</string>
```